Request packing, meaning several items placed in one Claude API request, is one of two ways to make a whole job finish sooner. Its caveat is that packing changes what the model reads, so the project's eval has to show that quality held before it counts as a win. The other way is to run the job's independent tasks concurrently. With concurrency, rate limits become the bound on how much sooner the job can end.